**Q: I opened a PR and an agent pushed commits to it for me. GitHub won't let me approve my own PR, but I think Agent Approval Check still lets me count as an approver. True?**

True, provided you have write access to the base repository. Under Agent Approval Check (anthropics/claude-code-action), a human approves either with a normal GitHub Approve review or with this comment:

```
/approve <sha>
```

Here `<sha>` is the current head commit, written as 12–40 hex characters. The comment path lets an author vouch for commits an agent pushed on their behalf. A fork-PR author without write access cannot self-count. You count as one approval only, and the rest must come from other reviewers with write access.